A wildlife charity's monthly donor report runs as a scheduled deployment on Claude Managed Agents, set up so the agent keeps writing while slow database exports finish. Months later, a volunteer developer wants to point the deployment at a different agent and assumes compatibility was settled at setup.

It gets checked again. The deployment has async tools on (`async_tools` set to `{"type": "enabled"}`), and the model support check runs at two moments: when `async_tools` is turned on, and when the deployment's agent is changed while it's on. The swap is the second case.

It is the same check that session creation uses, where a failure is a 400 with the error code `async_tools_unsupported`. It looks at the agent's model after any overrides and at the model of each predefined agent the agent lists, even one never started, but not at the advisor's model. The volunteer should confirm those models before swapping.